**Why Upload plugin still appears after plugin uploads are blocked in Claude Desktop on 3P**

Users of Claude Desktop on third-party (3P), version 19.39161.0 or later, can still see **Upload plugin** and **Create a plugin** after an administrator blocks plugin uploads. Those two items are also how users add skills, so they disappear only when skill creation is turned off too, with `skillCreationEnabled` at `false`. The block on uploading plugins, and on creating them with Claude, comes from setting `userPluginUploadsEnabled` to `false`, which removes neither earlier uploads nor the organization's own plugins.